# How Claude Desktop updates itself

On macOS and Windows, Claude Desktop downloads its updates automatically from Anthropic's update server, with no setup required. Linux works differently: new versions of the standard package come through apt, and the `disableAutoUpdates` key does not change that, whatever value it holds.

Administrators of third-party (3P) deployments can choose among three approaches. Leaving auto-update enabled is the recommended one, because fixes then reach users without IT having to act. A slower release channel delivers releases to devices later. Disabling auto-update hands the job to IT, which distributes each new version through its MDM (mobile device management) system on its own schedule.

## From download to install

A downloaded update is installed when the app restarts, and the app looks for a quiet moment to do so. Claude Desktop restarts itself once 10 minutes have passed with no Claude window in use and no task running. It also holds off while an export or import that someone started is still in progress. After this restart the app reopens by itself on macOS, while on Windows it may stay closed until a person opens it.

A quiet moment does not always arrive, so a deadline backs it up. If the update remains uninstalled 72 hours after the download, Claude Desktop waits for 10 minutes of user inactivity and then restarts. A notification appears one minute before that restart. This enforcement is always on. The 72 hours are not calendar hours: they count only while the app is open and the computer is awake, so a laptop that sleeps overnight reaches the deadline later than three days after the download.